Running twice for a single call is something a custom tool in Claude Managed Agents has to survive. Take a tool that appends a row to a report: if the Python process dies partway through, the tool is started again after the restart, and a careless implementation could append the row a second time. Developers should design such tools so that a repeat does no harm. This re-execution is how the reference custom tool loop, the async client pattern that can reconnect or restart, treats a tool that was in progress when its process died.